**First project here, and my company reaches Claude through the Google managed offering on Google Cloud. Which models have this preserved thinking feature I read about?**

Nine models have it there, through the Messages API. Preserved thinking determines whether Claude can use a thinking block, meaning its reasoning from an earlier turn, when your code sends that block back.

On Claude Models on Google Cloud (Google managed), the models are Claude Fable 5.2, Claude Mythos 5.2, Claude Fable 5.1, Claude Mythos 5.1, Claude Opus 5.6, Claude Opus 5.5, Claude Sonnet 5.6, Claude Sonnet 5.5, and Claude Haiku 5.5. Two other platforms share this exact Messages API lineup: Amazon Bedrock (bedrock-runtime) and Microsoft Foundry (hosted on Anthropic). On all of these models, the feature is always on.